Finding the tool calls that need your client's answer in Claude Managed Agents (beta) means looking for the value `ask`, and the field that holds it is spelled by language. C# and Go developers read `EvaluatedPermission`, with a capital first letter. Java and PHP developers read `evaluatedPermission`, starting in lowercase. Both spellings refer to the same field of the tool call, `evaluated_permission`.